Connecting a shopping or merchant agent to your own services, without the Claude Code plugin, means implementing that agent's backend interface from the open-source Claude for commerce blueprint. Questions come up along the way about identity and credentials, about ordered flows, about the hand-off to checkout, and about products with options. The place in the Claude for commerce repository that walks through each of these is the backend guide.